**Initial setup for Claude on Bedrock**

Bedrock access to Claude began with two setup steps, according to the Claude Cookbook guide "Retrieval augmented generation" (July 2, 2024, written for older Claude 3 models). The developer installed and configured the AWS CLI, and installed an SDK for accessing Bedrock. Authentication and client creation were materially different, later steps, and an answer that jumped straight to them was graded incorrect for skipping these prerequisites.